**Did my editor paste this constant twice?**

*Setting up regex tool search for Claude in Go, autocomplete gave me an identifier with the tool name on both sides of "Type". It looks like a glitch. What is the literal supposed to be?*

Autocomplete got it right. The Anthropic Go SDK's constant for the regex tool-search tool has `ToolSearchToolRegex20251119` before the word `Type` and again after it. The complete declaration is:

```go
anthropic.ToolSearchToolRegex20251119Param{
    Type: anthropic.ToolSearchToolRegex20251119TypeToolSearchToolRegex20251119,
}
```

Keep that `Type` line. Most Anthropic-defined tools can be written as an empty struct literal, but the tool-search params have a string-enum `Type` that must be set explicitly. As with any Anthropic-defined tool, wrap the struct in a `ToolUnionParam` through its matching `Of*` field before adding it to the request's `Tools`.